Staff at a veterinary hospital are paid every other Friday, so the month often ends mid-cycle with wages earned and unpaid. Accountant Renée needs to record those wages along with related staff costs. The journal-entry-prep skill in Anthropic's Finance & Accounting plugin handles this through payroll accruals, which accrue compensation and related costs for the period. It gives four typical entries:

- Salary accrual, for pay periods not aligned with month-end: debit salary expense by department, credit accrued payroll.
- Bonus accrual: debit bonus expense by department, credit accrued bonus.
- Benefits accrual: debit benefits expense, credit accrued benefits.
- Payroll tax accrual: debit payroll tax expense, credit accrued payroll taxes.

The hospital's mid-cycle month end is the condition that calls for the first entry. The skill says qualified financial professionals should review all entries before posting.